**Q:** I'm new to writing for search. A friend told me to pick a bunch of keywords and repeat them as often as I can. Is that the approach Anthropic's marketing plugin takes?

**A:** No. The `content-creation` skill in the marketing plugin of Anthropic's knowledge-work-plugins GitHub repository warns against keyword-stuffing and says to write for humans first. It advises identifying one primary keyword and 2-3 secondary keywords for each piece. The primary keyword has five assigned places: the headline, the first paragraph, one subheading, the meta description and the URL slug. Secondary keywords are used naturally in the body copy and in subheadings.